While reviewing a colleague's Claude Code managed settings for Claude Desktop on 3P, an infrastructure engineer sees custom rule lists with no `"$defaults"` entry. He wonders which built-in rules were lost.

These `autoMode` lists tune the Auto mode classifier, which blocks actions it judges risky. In tasks and local Code sessions, Claude Code combines them with the `environment`, `allow`, and `soft_deny` lists that Claude Desktop sends, which start with `"$defaults"`. Without that entry:

- **`soft_deny`** keeps its built-in rules, because Claude Desktop's list restores them.
- **`hard_deny`** can replace the built-in `hard_deny` rules.
- **`allow` or `environment`**, if it has entries, doesn't get its built-in entries restored, though Claude Desktop's own entries still apply. Before Claude Desktop 6.6395.0, Claude Desktop's list restored the built-in `environment` entries.

Adding `"$defaults"` at the start of each list keeps the built-in rules.